`contact_center:write:user_skill:admin` is the granular OAuth scope for Assign user's skills in Zoom Contact Center's Users API, and `contact_center:delete:user_skill:admin` is the scope for Unassign user's skill. The Zoom plugin in Anthropic's knowledge-work-plugins repository records these in `granular-scopes.md` together with two read scopes: `contact_center:read:list_user_skills:admin` for List user's skills and `contact_center:read:list_user_queues:admin` for List user's queues.